**WebMCP Evaluator: scope, output and tools**

WebMCP Evaluator is a plugin listed in the Claude marketplace. It reviews one public HTTPS page and returns an actionable, detailed review and build plan for making that page ready for AI agents. Two limits are built into that description. The unit of review is a single page, and that page has to be public and served over HTTPS.

The marketplace listing sets the plugin's output apart from general guidance. It describes the result as "based on your content, not generalized advice," meaning that the plan is drawn from what the reviewed page itself contains.

A build plan from WebMCP Evaluator is organized into three parts:

1. Registered tools
2. Recommended tools
3. A do-not-expose list

The word "tools" needs care here, because it refers to two separate things. In the first two parts of the plan, it means WebMCP tools belonging to the page under review, either in place today or proposed for it. The plugin also has tools of its own, and the listing names three of them:

- `evaluate_webmcp`
- `get_credits`
- `reload_credits`

These three names belong to WebMCP Evaluator itself. They are a different set from the registered and recommended tools that appear in a plan, which depend on the page being reviewed.